**Q: A colleague sent me a draft full of sloppy case references, some properly cited and some barely recognizable. Does Claude with Descrybe need clean citations before it can track them down?**

Clean citations are not required, according to the Descrybe Legal Engine listing in the Claude marketplace. It states that the Descrybe Connector, which gives Claude research tools for U.S. primary law, can find cases from citations or from messy references. The connector can also extract authorities from pasted text, which fits a draft like the one you received. The two tool names to know are `find_case_from_reference` and `extract_case_references`, both of which appear among the connector's listed tools.